When no research platform is connected, the `/pre-meeting` skill of Claude for Financial Advisors leaves it out of the prep document entirely. It does not appear on the Data Note's Sources line, as a "— pending" or gap line, or as an action item, and nothing is pasted or uploaded in its place. A topic the advisor named still goes in as a talking point written from the household's own sources and the advisor's question. Claude is told to look for the platform's tools by the system's own name, for example "Capital Group".